Five kinds of resources can be written down as files in a repository and then applied from the command line: agents, environments, skills, memory stores, and deployments. Once those files exist, a developer runs a single command in Anthropic's ant CLI, which prints a plan for the developer to approve. That describe, run, and approve workflow belongs to `ant apply`, added in ant CLI version 1.30.0.

```
ant apply
```